Someone using Claude through the Google managed option on Google Cloud identifies the project, location, publisher and model in the address itself. The project ID follows `projects/`, `global` follows `locations/`, `anthropic` follows `publishers/` and `claude-opus-5-5` follows `models/`. A POST to that path on `aiplatform.googleapis.com`, ending in the `:rawPredict` method, produces the message:

```
https://aiplatform.googleapis.com/v1/projects/$ANTHROPIC_VERTEX_PROJECT_ID/locations/global/publishers/anthropic/models/claude-opus-5-5:rawPredict
```